**Q: CloudTrail has error entries against the AWS KMS key we use for Claude's CMEK. Did I misconfigure something?**

An error entry alone doesn't prove that. When your customer-managed encryption key (CMEK) lives in AWS KMS, your cloud's audit log can record every operation Anthropic performs with it, and in AWS CloudTrail some of the entries are expected errors. Only some errors fall into that group, so compare what you see against the expected errors Anthropic describes before you change anything. CloudTrail is the right place for this review, because Anthropic's Compliance API Activity Feed shows CMEK configuration changes but not key operations.